The event history of a Claude Managed Agents session can include events that are still waiting in the queue. A client merging that history with the live stream after a reconnect should leave them alone: the stream delivers each one after it is processed. Recording a queued event's ID in the set of seen IDs would make the deduplication check discard that later delivery. The field that identifies these entries is `processed_at`, which has no value while the event is queued.